A rooftop cinema in Paris uses the Claude API to tell guests whether tonight's screening will stay dry. Its JSON serializer removes objects that have empty strings, and it has been deleting a reasoning block whose text is `""`.

That `thinking` block must survive. On a model that supports thinking with tool use, such as Claude Opus 5, the block goes back with its `signature` even when the `thinking` text is empty. The follow-up request has three messages: the original question, the unchanged assistant message, and a user message whose `tool_result` names the call in `tool_use_id`.

```json
{
  "messages": [
    { "role": "user", "content": "What's the weather in Paris?" },
    {
      "role": "assistant",
      "content": [
        {
          "type": "thinking",
          "thinking": "",
          "signature": "EqMBCkYICxIM..."
        },
        {
          "type": "tool_use",
          "id": "toolu_01CswdEQBMshySk6Y9DFKrfq",
          "name": "get_weather",
          "input": { "location": "Paris" }
        }
      ]
    },
    {
      "role": "user",
      "content": [
        {
          "type": "tool_result",
          "tool_use_id": "toolu_01CswdEQBMshySk6Y9DFKrfq",
          "content": "20°C, sunny"
        }
      ]
    }
  ]
}
```